Say you repeat a failed plugin create on Claude Platform to see whether it was stored, and the Plugins API answers `413` or `429`. Neither reply gives the answer you were testing for. Treat it as a fresh failure and act on the status: correct the cause of a `413`, or wait out `retry-after` on a `429`. Only success and `409 plugin_name_taken` have special meaning when Create a plugin is resent; all other responses fall under the ordinary rules for failed uploads.